Olu administers developer tools for a game studio. In the middle of the workday he pushes a change to the centrally managed Claude Code configuration, and he wonders whether sessions already open will look again at each developer's identity certificate or keep what they loaded that morning.

The files in question are the mutual TLS (mTLS) client certificate and private key, whose paths are given by `CLAUDE_CODE_CLIENT_CERT` and `CLAUDE_CODE_CLIENT_KEY`. Claude Code first reads them at startup. It then reads them again every time it applies settings, and an organization changing the `env` block in managed settings mid-session is one such occasion. So when a running session applies Olu's `env` change, it re-reads both files, and if they have been replaced, it presents the new pair on the next request.